A staff engineer named Tomás has been splitting a large migration into dozens of short Claude Code sessions and re-explaining the plan each time. He would rather hand over the whole job once.

Dynamic workflows in Claude Code address this. Available on Claude Enterprise plans, they let Claude carry a large engineering task, such as a migration, an audit or a codebase-wide bug hunt, from start to finish within a single Claude Code session. June 8, 2026 is the date on which they become available and turn on by default for the entire Enterprise organization.

Tomás should bring in his administrators too. One run can last for hours and consume more tokens than a typical session, so admins should decide who gets access before June 8, 2026.